Two example one-click actions in the email-agent demo of `anthropics/claude-agent-sdk-demos` differ in whether they alter mail, and their TypeScript return values differ too. `summarize_ceo_weekly_updates` only reads emails, and its successful `ActionResult` holds `success`, `message` and `data`. `label_urgent_customer_support` labels and stars emails; it reports `totalChecked`, `urgentFound` and `vipCount` in `data` and adds one more field that the summary action leaves out, `refreshInbox: true`.